# Lab exercise: finish the click handler for a pushed sign-in

**Setting.** A Python back end offers Sign in with Claude, a Beta Service whose endpoints and behavior can change. A sign-in can begin in two ways: the values travel in the authorization URL, or the back end sends them ahead as a pushed authorization request (PAR). This team wants the values kept out of the browser, so it picked PAR. The browser will hold nothing but the client ID and a short-lived `request_uri`.

**Given.** A function `push_authorization_request()` posts to `https://auth.claude.com/v1/oauth/par`, raises an exception on an HTTP error, and otherwise returns a dict with the keys `state`, `nonce`, `code_verifier`, and `request_uri`.

**Task.** Build the URL for the redirect, and decide when the push runs.

**Solution.**

```python
from urllib.parse import urlencode

AUTH = "https://auth.claude.com"


def authorize_url(par: dict) -> str:
    query = urlencode({"client_id": CLIENT_ID, "request_uri": par["request_uri"]})
    return f"{AUTH}/oauth/authorize?{query}"


par = push_authorization_request()
redirect_to = authorize_url(par)
```

`CLIENT_ID` is the client ID of your registered sign-in app.

**Grading notes.**

1. The two paths have separate callers. The back end posts to `/v1/oauth/par`, and the browser is directed to `/oauth/authorize`.
2. The query string holds exactly `client_id` and `request_uri`.
3. The handler answers the click with status 302 to `redirect_to`.
4. The last two lines run on every click, and the contents of `par` are saved in the clicking user's session.
5. When the push fails, no redirect is sent. In this solution, the exception stops execution before `authorize_url` is reached.